# Site safety before and after /loop: a comparison

Anthropic's case study of Presien, a company that makes safety technology for construction and mining, compares safety work before and after Presien created its /loop platform with Claude. The study opens with two figures: less than 5% of the massive amount of data these sites generate is ever acted on, and the U.S. Bureau of Labor Statistics estimates that a worker dies from a preventable injury in the U.S. every 104 minutes.

**Reviewing risk.** Before /loop, workflows were manual and reactive, and managers sifted through dashboards and video clips. With Claude, safety managers moved from hours of daily video review to an AI-generated risk briefing at the start of each day.

**Compliance.** Teams previously had no way to cross-reference alerts against regulations, catch compliance issues before they became incidents, or gain insights across a project. Compliance monitoring has since moved from periodic manual checks to continuous, policy-aware analysis.

**Briefings and reports.** Reports used to be compiled by hand, and safety briefings were often generic. Supervisor briefings are now generated from real incidents observed hours earlier, in place of generic templates.

**Timing.** /loop runs 24 hours a day and reviews events as they happen. A critical detection triggers immediate attention, while other detections wait in a queue for morning review, so the analysis is ready when the safety manager begins work.

The case study reports that critical safety events fell by over 70% in the first three months across early deployments.